When Claude Desktop on 3P presents a device-code sign-in for the bootstrap server although an OpenID Connect provider was configured in the MDM profile, the profile's format is a possible cause. The app gives no warning if the provider's attributes arrive as separate values, for instance `bootstrapOidc.clientId`; it simply falls back to the device code. The fix is to put all the attributes together in a single JSON string and make that string the value of `bootstrapOidc`.